**Different teams, different features**

Dmitri manages internal tools at a retail chain. The finance team and the store-support team both use Claude, and he wants each to have access to a different set of features. His plan so far is a spreadsheet of names and a reminder to check it.

Claude Enterprise handles this with role-based access, which has two layers. First, every member's baseline permissions come from a role: Primary Owner, Owner, Admin, or User. Second, on Enterprise plans, custom roles assigned to groups control feature access group by group.

So Dmitri assigns one custom role to the finance group and another to the store-support group, while the four standard roles continue to set what each person can do at baseline. Assigning admin roles is also on the Claude Enterprise pre-launch checklist.